Before approving Claude Code's auto mode for her engineering group, a tooling lead named Farah wants to write down which model makes the permission calls, and whether that model can change partway through someone's working session.

Auto mode relies on a permission classifier, and one release note covers both points. In Claude Code 2.1.210, dated July 14, 2026, the classifier was changed to default to Sonnet 5 for external sessions. That choice was validated on the session's first request and then pinned for the session, so it stayed fixed from that request onward.

Farah records the conditions along with the model name: Sonnet 5 was a default, it was stated for external sessions, and it arrived in 2.1.210. She asks her engineers to run `claude --version` so she knows whose installs predate the change.